The owner of a small real estate agency gave every agent access to an AI system and expected the paperwork backlog to vanish. A month later, some agents ignore it and others forward its drafts without reading them. She asks whether the technology is overrated. The Claude Academy course "AI Fluency: Framework and Foundations" gives a warning that fits her case: AI systems are powerful but not magical solutions, and they are only as useful and safe as people enable them to be through thoughtful engagement. The course's AI Fluency Framework gives her agents four competencies to practice: Delegation (deciding which work to do with AI), Description (communicating effectively with it), Discernment (evaluating what it produces), and Diligence (ensuring responsible collaboration).